An invoicing product hands long reconciliation jobs to an agent and emails the accountant when a job's state changes. The developer wrote a loop that asks the API about every open session every few seconds, and most of those requests report nothing new.

Webhooks in Claude Managed Agents (beta) remove the loop. They notify an application of session state changes with no polling, a session being one run of an agent. Setting them up has three parts:

1. Register the receiving endpoint in the Console.
2. Verify each delivery with HMAC before acting on it.
3. Fetch the details from the API, because the payload is thin.

The third step shapes the handler's design. The invoicing backend treats a delivery as a signal that something changed, retrieves what it needs to know about the session, and then decides whether to send the email.